**Tracking multi-step runs across a spending pause**

A video studio's pipeline uses agents to draft subtitles for a batch of episodes, with several runs in flight. The spending limit hits midway. A producer presses stop, and the developer must decide whether to display those runs as ended or as waiting.

They are waiting. In a Claude Managed Agents session with a dynamic workflow run open, a `user.interrupt` sent at the budget cap ends no run, because the budget has already paused them.

The runs report their own state through events. Each run that the budget pauses gets `workflow_run.status_idle`, and then `workflow_run.status_running` when it resumes. The interface can show "paused" on the first event and "running" on the second. Resuming comes from updating the session's budget, either to a value above the consumed list cost or to `"budget": null`.